**How do I send a test span to a telemetry destination when I reach Claude through Google Cloud (Anthropic managed)?**

Send an empty POST to `claude.googleapis.com` and authenticate with an access token from gcloud. The URL names your project first, followed by the usual Claude API path for testing a destination:

```bash
curl https://claude.googleapis.com/v1/projects/$ANTHROPIC_GOOGLE_CLOUD_PROJECT/locations/global/claudeOrganization/invoke/v1/organizations/telemetry_destinations/$DESTINATION_ID/test \
    -X POST \
    -H 'Content-Length: 0' \
    -H 'anthropic-version: 2026-10-21' \
    -H "Authorization: Bearer $(gcloud auth application-default print-access-token)"
```

Fill in `ANTHROPIC_GOOGLE_CLOUD_PROJECT` with your project and `DESTINATION_ID` with the destination's `tdst_` ID. The bearer token comes from `gcloud auth application-default print-access-token`. A 200 response doesn't confirm delivery, so read `result.type` in the body for `success` or `failure`.